# Troubleshooting: Cannot Locate an Official MCP SDK

These entries cover common mistakes when looking for an official Model Context Protocol (MCP) SDK online.

**Symptom: You guessed a documentation address for TypeScript or Python using the full language name.**
These two sites use abbreviations. TypeScript is at ts.sdk.modelcontextprotocol.io and Python is at py.sdk.modelcontextprotocol.io. Their GitHub repositories, by contrast, spell the names out: `typescript-sdk` and `python-sdk`.

**Symptom: You cannot work out how to write C# in an address.**
Use `csharp` in both places. The site is csharp.sdk.modelcontextprotocol.io and the repository is `modelcontextprotocol/csharp-sdk`.

**Symptom: You see no documentation site for Swift.**
The Swift SDK is listed with its repository only, github.com/modelcontextprotocol/swift-sdk, so begin there. The missing link says nothing about its tier, the classification given to each official SDK. In the 2026-07-28 MCP documentation, Swift is Tier 1 together with TypeScript, Python, C#, Go, Rust and Ruby.

**Symptom: You need one of the remaining documentation sites.**
Go, Rust, Ruby, Java, PHP and Kotlin each use the lowercase language name followed by `.sdk.modelcontextprotocol.io`, as in rust.sdk.modelcontextprotocol.io.

**Symptom: You found a repository and are unsure whether it is the official SDK.**
Check the owner and the name. The official repositories are on GitHub under the `modelcontextprotocol` organization, and there are ten: `typescript-sdk`, `python-sdk`, `csharp-sdk`, `go-sdk`, `rust-sdk`, `ruby-sdk`, `swift-sdk`, `java-sdk`, `php-sdk` and `kotlin-sdk`. A repository with a different owner or name is not one of the listed official SDKs.